**Choosing a model and reasoning level for a spawned agent (Claude Code)**

A newly launched agent in Claude Code can be given its own model and its own amount of reasoning. Four values select the model: `"sonnet"`, `"opus"`, `"haiku"` and `"fable"`. Reasoning effort is one of `"low"`, `"medium"`, `"high"`, `"xhigh"` or `"max"`. A tool input seen through the Python Agent SDK could read:

```python
{
    "description": "Review the parser module",
    "prompt": "Review the parser module for bugs",
    "model": "fable",
    "effort": "xhigh",
}
```

Either key can be `None`. They are the `model` and `effort` inputs of the `Agent` tool.